**Code review: a spend limit helper built on the Anthropic Python SDK**

A teammate submitted a module for the beta organization spend limit methods. The draft wrote limits with a method called `create`, and it annotated the results of approving and denying an increase request with the same type. The corrected version follows, where `client` is the SDK client and `params` carries each call's keyword arguments.

```python
limits = client.beta.organization.spend_limits

def write_limit(**params):
    return limits.set(**params)

def effective_limits(**params):
    return limits.effective.list(**params)

def decide(request_id, approved, **params):
    if approved:
        return limits.increase_requests.approve(request_id, **params)
    return limits.increase_requests.deny(request_id, **params)
```

**Writing a limit.** `spend_limits` has no `create` and no `update`. The write is `set(**params)`, a POST to /v1/organizations/spend_limits that returns `BetaSpendLimit`. Its siblings are `retrieve(spend_limit_id)`, which also returns `BetaSpendLimit`, `list(**params)`, which returns `SyncPageCursor[BetaSpendLimit]`, and `delete(spend_limit_id)`, which returns `SpendLimitDeleteResponse`.

**Effective limits.** The item type changes in `effective_limits`. The call `effective.list(**params)` sends GET /v1/organizations/spend_limits/effective and returns `SyncPageCursor[BetaSpendSummary]`, so code written for `BetaSpendLimit` items should not be pointed at it.

**Deciding a request.** `decide` can return two types. Approval posts to /v1/organizations/spend_limit_increase_requests/{spend_limit_increase_request_id}/approve and returns `IncreaseRequestApproveResponse`. Denial posts to the matching path ending in /deny and returns `BetaSpendLimitIncreaseRequest`. Callers must handle both.

**A missing piece.** The module needs a way to look at requests before deciding. Add `increase_requests.list(**params)`, which returns `SyncPageCursor[BetaSpendLimitIncreaseRequest]`, and `increase_requests.retrieve(spend_limit_increase_request_id)`, which returns one `BetaSpendLimitIncreaseRequest`. Both are GET requests on /v1/organizations/spend_limit_increase_requests, with the identifier appended for `retrieve`. That path is not nested under /spend_limits, even though the Python attribute is.